**Q: If break-trace finds the cause, it books the correcting entry too, right?**

No. The break-trace skill, in the GL Reconciler plugin of Anthropic's anthropics/financial-services repository, only diagnoses reconciliation breaks, the mismatches between a general ledger and a subledger. Its closing line draws the boundary: "Only the resolver writes adjustments — this skill diagnoses, it does not post."

What break-trace delivers is a one-sentence root cause along with an owner, an expected clear date and an action, even when that action is adjust. The repository's README sets a broader limit for all of its agents: they do not post to a ledger, and every output is staged for human sign-off.